# Decision guide: matching a Zoom Video SDK Flutter symptom to its likely cause

The Zoom plugin in the GitHub repository `anthropics/knowledge-work-plugins` contains a five-minute preflight runbook for Video SDK on Flutter. Two of its parts work well together: the quick probes, which are short tests of whether the integration behaves, and the fast decision tree, which maps a symptom to a probable cause.

## Run the three probes

The runbook lists three conditions to test:

- Token issuance and the join flow succeed once end-to-end.
- Audio/video publish-subscribe operations complete with the expected callbacks.
- Leaving and rejoining works without leaked listener or stream state.

## Pick the branch that fits

| Symptom | Where the runbook points |
|---|---|
| Join fails immediately | Invalid or expired token, or a session field mismatch |
| Media state is stuck | Listener binding or ordering issue, or a permission or device problem |
| Behavior is inconsistent after an update | Version mismatch between the wrapper and the native SDK |

**Does the join fail right away?** Look at whether the session token is valid and unexpired, and at whether the session fields match.

**Is media state stuck?** The runbook offers two directions here. Either the event listeners are bound incorrectly or in the wrong order, or the trouble lies with a permission or a device.

**Did the inconsistency appear after an update?** The decision tree gives a single cause for this branch, so compare the wrapper's version with the native SDK's version.